**Email contact for Anthropic's bots**

Email is the way for site owners to contact Anthropic about its web robots, ClaudeBot, Claude-User and Claude-SearchBot. It is available to people who have further questions about the bots and to people who believe that the bots may be malfunctioning. Anthropic asks that the message come from an email address that includes the domain the report is about, since reports are otherwise difficult to verify.